**The `workflow_router` example listener**

`workflow_router`, named "Workflow Automation Router", is the example listener for the `email_labeled` event in the email-agent demo of `anthropics/claude-agent-sdk-demos`. That event fires when a label is added to an email and passes `{ email: Email, label: string }` as `data`. The TypeScript handler triggers workflows according to the label. For "action-required", it stars the email and then sends a high-priority notification containing the subject.

```typescript
if (data.label === "action-required") {
  await context.starEmail(data.email.messageId);
  await context.notify(`Action needed: ${data.email.subject}`, {
    priority: "high"
  });
}
```